Claude Opus 5.5 is now a legacy model, and its lifecycle status reads "Active (legacy)". The model is still available to developers on Claude Platform. Anthropic released it on September 22, 2026, and lists its retirement as not sooner than September 22, 2027, one year after release. Developers who use `claude-opus-5-5` should consider migrating to Claude Opus 5.6, which is the current Opus model.